An Enterprise administrator who wants to track activity on Claude projects that use the new version (beta) should look in the Compliance API activity feed, where those projects appear under the same events as classic projects. A file produced by the "Export logs" button won't help here: audit log exports omit both the new version of projects and any change to its setting.